An application has needs for both response speed and output quality, and Anthropic's Claude models differ in capabilities and performance characteristics. Weighing those two needs against the available range is how a developer lands on an appropriate model, for example Claude Haiku 5.5 when speed is critical. This step, choosing the right model, ranks among the most direct ways to lower latency on the Claude API.